A new `budget` value for a Claude Managed Agents session at `budget_reached` has one requirement: it must be above the consumed list cost, meaning the spend that the platform has tracked for the session so far. How it compares with the old cap plays no part, and the replacement may be higher or lower than the cap that it replaces. When the update is accepted, the session's paused work resumes with no further action from the client.